Dev is a freelance developer whose Kotlin chatbot project builds cleanly, but he has no credential for talking to Claude. His first idea is to paste whatever key he gets into a message to a collaborator so that they can both test.

The Kotlin client from the Model Context Protocol (MCP) "Build an MCP client" tutorial needs an Anthropic API key, which Dev obtains from the Claude Console. He sets it as an environment variable named `ANTHROPIC_API_KEY`, replacing the placeholder with his real key:

```bash
export ANTHROPIC_API_KEY='your-anthropic-api-key-here'
```

The key comes with a warning: `ANTHROPIC_API_KEY` must be kept secure, so Dev drops the plan to send it around. In the client code, the `MCPClient(apiKey: String)` class takes the key as a constructor argument and uses it to build the Anthropic Java SDK client that sends requests to Claude.